**Does the math-olympiad plugin come with any guidance on building optimal constructions, or is it only about checking proofs?**

It does include such guidance. The math-olympiad skill, part of the math-olympiad plugin in the GitHub repository anthropics/claude-plugins-official, has a reference file named `known_constructions.md`, titled "Construction Patterns". That file gathers methodological patterns for finding optimal constructions. Three are covered. "Spread vs cluster" concerns problems where the symmetric arrangement is often the worst one. "Moment curve for distinctness" produces n vectors in ℝ^k of which any k are linearly independent. The third pattern is about recognizing √n structure when brute-forced small cases fit `an + b√n + c` better than `an + b`. The file's path is `plugins/math-olympiad/skills/math-olympiad/references/known_constructions.md`.